**Measuring browser toolset overhead before and after sending**

*New here. I customized which browser actions Claude gets, so the published token estimates don't match my setup. Must I run a real request to learn the size?*

You have one option before sending and one after. Beforehand, the token counting endpoint gives an estimate for a request that declares `browser_toolset_20260801`, Claude's browser use toolset. Afterward, the `usage` field in the Messages API response reports the exact count for that request. The published figures are approximate: about 6,600 input tokens for the default members, about 880 more with all four optional members, and fewer when `configs` disables some. Use token counting for planning, and treat `usage` as the precise number.